# Decision Guide: Does Moneytree Address Your Financial Question?

Moneytree is a plugin in the Claude marketplace for exploring financial data in conversation with Claude. The questions below match common concerns against what its listing claims and which tools it includes.

**Are you preparing for a major life event?** The listing's "Plan ahead with confidence" item applies. It says that Moneytree helps users get ready for the milestones that matter, "from marriage to kids to retirement".

**Do you want to know whether your finances are on course?** The same planning item covers this. According to the listing, users can know whether they're on track to stay financially healthy.

**Are you worried about overlooking something minor?** Look to the item titled "Keep sight of the whole picture". Moneytree's listing says that users never miss the small things, and it illustrates the point with a subscription whose price quietly climbs over time.

**Do you need to check which kinds of data the tools name?** Moneytree provides eight tools, all with names that start with `list-`. They are `list-accounts`, `list-balances`, `list-categories` and `list-institutions`, followed by `list-investments`, `list-transactions`, `list-unusual-transactions` and `list-utilities-insights`.

A person planning for retirement who also suspects that a subscription has become more expensive would find both concerns named in the Moneytree listing. The first falls under planning ahead, and the second falls under keeping sight of the whole picture.